Reading Rust code for Claude Managed Agents, a reviewer may notice that no line sets a beta header even though the feature is in beta. That is correct code. The SDK methods for the feature add the header themselves, so manual handling is unnecessary. Those methods are the ones reached through `client.beta()`, for example `client.beta().environments()`, `client.beta().agents()` and `client.beta().vaults()`.